# Reverting: which thinking blocks pass afterward

Reverting means restoring whatever your code changed in a conversation with a preserved-thinking model such as `claude-fable-5-2`. It's an alternative fix for the Claude API's "bound to a different conversation" 400 error when the change was recent. Thinking produced before the change becomes valid once more. Thinking produced after it now fails. Handle those newer blocks by removing them, or by continuing to send `thinking.block_binding.prefix_mismatch_behavior: "drop_block"` with the beta header `thinking-binding-controls-2026-08-01` so the API drops them.